Interrupting Claude Code and dropping the pending messages in the same request is possible for a client that speaks the CLI's control protocol itself, bypassing the TypeScript Agent SDK's `interrupt()`. The dropped messages never run, and the interrupt receipt reports them in `cancelled` while `still_queued` comes back empty. Look for `interrupt_cancel_queued_v1` in `SDKSystemMessage.capabilities`, which Claude Code advertises from v2.1.219. An older CLI disregards the setting, so its queued messages still run. The setting goes on the `interrupt` control request as `cancel_queued: true`.